**A typo in Claude Code's `crossSessionInbound` setting**

*Oops, I wrote `"crossSessionInbound": "acept"` and now messages from my other sessions only show up as notices. I figured a bad value would just be ignored?*

Claude Code doesn't ignore it. An unrecognized value for `crossSessionInbound` triggers a warning, and the handling depends on where the value came from.

In a user, project, local, or `--settings` file, it counts as `hold` in that file, meaning a notice appears and the message isn't delivered to Claude. Messages are still refused if your other settings come out to `refuse`. To clear the hold, correct the value to `accept`, `hold`, or `refuse`, or delete it.

Managed settings are treated more strictly: the bad value acts as `refuse`, discarding messages, until an administrator repairs it.